**I assumed that once a teammate adds my Claude Code marketplace, I could flag a plugin so it gets installed and switched on for them automatically. Where's that flag?**

That flag doesn't exist. No field on a plugin entry in `marketplace.json`, the catalog file behind a Claude Code marketplace, installs or enables a plugin without the user asking. Normally a user installs one by the entry's `name` and the marketplace's top-level `name`:

```
/plugin install code-formatter@your-marketplace
```

To put a plugin on a fleet of machines without each person requesting it, an admin uses `enabledPlugins` in managed settings. That route runs through the organization's administration and can't be triggered from the catalog.